In the Anthropic Python SDK, `m.capabilities` on a Claude Models API model object `m` is either a typed object or `None`. Code therefore tests it before going deeper, and then reads `.supported` at the leaf, the final step of the capability path. An assignment expression handles the guard in one line:

```python
m = client.models.retrieve("claude-opus-4-8")
if caps := m.capabilities:
    print(caps.image_input.supported)
```